**One service, several workspaces. Can a single Claude API key cover them all, and does my request code change?**

Yes to both. When you create the Developer API key in the Claude Console, the **Scope** setting names the workspace the key works in. For a key that needs more than one workspace, choose **Organization** as the scope. That choice adds a requirement to your code: every Claude API request made with the key must name a workspace in the `anthropic-workspace-id` header. Plan for your service to set that header on each call, identifying whichever workspace the particular request is meant for.